**Why a branch or tag doesn't work for design system plugins**

An admin who points Claude Desktop on third-party (3P) at a branch or tag of a Git repository of design systems hasn't met the requirement: the marketplace entry needs one exact commit, written with all 40 characters, such as `3f9c1a7be04d52816f0c9d3e8a7b64125de0f983`. Updating a design system means publishing a new version and changing that commit in the settings. When a design system doesn't appear and `main.log` shows `unpinned` with the plugin's name, the fix for a Git marketplace is to put the full commit in `ref`.